A finance-minded engineering manager is about to let a second team into her company's Anthropic workspace. She pays for the container service that runs agent sessions and wants to know who can end up spending that money.

The README of the Daytona demo in anthropics/claude-quickstarts gives a direct warning. Anyone who can create a session in the workspace with the self-hosted environment's `environment_id` gets a sandbox on the operator's Daytona bill. This follows from the design: `daytona_webhook.py` drains the environment's work queue and creates a Daytona sandbox for each session it claims. In the README's words, "The environment is the unit of trust." For her, members of the new team who can create sessions there with that ID can run up Daytona charges.